**Console settings ignored in the terminal and in VS Code**

Claude Code in a terminal and in VS Code can stop following Enterprise Admin Console settings on a device. In an organization on Claude Desktop on third-party (3P) that lets developers sign in from Claude Code, one cause is a deployment of Claude Code managed settings that carry `DISABLE_AUTOUPDATER` to stop plugin updates. Two alternatives avoid the problem. The administrator can follow the procedure named "Keep managed settings beside the console", or stop the updates with a Claude Desktop key: `disableAutoUpdates`, `disableNonessentialTelemetry` or `userPluginMarketplacesEnabled`.